**Managed Agents advisor compared with the advisor tool**

The Claude Managed Agents advisor, a model that a session consults, is set through the agent's `multiagent` block, whereas the Claude API advisor tool (beta `advisor-tool-2026-03-01`) is a tool definition. Beyond configuration, two differences remain. First, Managed Agents offers no `max_uses`, `max_tokens` or `caching` option for its advisor. Second, the advice is delivered as thread events on the session's event stream, so there are no `advisor_tool_result` blocks to parse.